**The message "Permission to use Monitor has been denied"**

Claude Code v2.1.319 or later can refuse a background watch with `Permission to use Monitor has been denied: it runs code as Bash does, and a rule denies Bash.` This refusal comes on the next `Monitor` call after a rule denying all Bash commands is added partway through a session. Had that rule existed at session start, the Monitor tool would be missing entirely. The rule responsible is a deny rule written `Bash` or `Bash(*)`.